# Worked example: sorting Claude Opus 5.6 errors by cause

After pointing several workloads at Claude Opus 5.6 (`claude-opus-5-6`), a team sees four kinds of failure. Each one traces to a different rule.

**Case 1: a 403 error on Google Cloud.** The workload runs on Claude Models on Google Cloud (Google managed). Claude Opus 5.6 returns 403 there while data sharing is off, unless the project is approved to use the model with zero data retention (ZDR). The project has no such approval, so the remedy is to turn on data sharing.

**Case 2: a 400 error on the Claude API under Legacy ZDR.** Legacy ZDR means any ZDR arrangement other than Enterprise Frontier Safeguards ZDR. The team finds that its arrangement does not cover the model. It enables 30-day retention for one workspace and calls Claude Opus 5.6 from there. Because the setting is workspace-wide, anything needing Legacy ZDR would stay in a separate workspace on a model without a retention requirement.

**Case 3: a 400 error on a request with fallbacks.** The request uses the fallback models beta, and its `fallbacks` list includes a model that is not permitted for Claude Opus 5.6. Limiting the list to permitted fallback models satisfies the rule.

**Case 4: a 400 error partway through a conversation.** The application modifies old turns and also returns thinking blocks. Claude Opus 5.6 requires earlier turns to be left as they were in that situation, so the team stops editing them.